**Exercise with solution: a lookup for text editor tool overhead**

*Problem.* You are building a format conversion workflow in which Claude turns files from one format into another. Conversion is one use of the text editor tool, which lets Claude work directly with a code base; others include IDE integration, code review systems, debugging assistants and automated documentation. Requests use tool version `text_editor_20250728` and rotate among `claude-haiku-4-5-20251001`, `claude-opus-4-6`, `claude-opus-4-7` and `claude-mythos-preview`. Write a Python lookup for the additional input tokens the tool needs, then total them for one request to each model.

*Solution.*

```python
TEXT_EDITOR_20250728_OVERHEAD = {
    "claude-haiku-4-5-20251001": 745,
    "claude-opus-4-6": 745,
    "claude-opus-4-7": 974,
    "claude-mythos-preview": 974,
}

total = sum(TEXT_EDITOR_20250728_OVERHEAD.values())  # 3438
```

*Reasoning.* The key is the model, because the overhead varies by model even though the tool version stays fixed. The dividing line falls between 4.6 and 4.7. Claude Haiku 4.5 and Claude Opus 4.6 are in the group of Claude 4.6 and earlier models, which need 745 additional input tokens. Claude Opus 4.7 opens the group of Claude 4.7 and later models, which need 974. Claude Mythos Preview cannot be placed by comparing version numbers, so an explicit entry is safer than parsing the model ID; it shares the 974 figure. The total is 2 × 745 + 2 × 974 = 3,438 input tokens.

*Follow-up.* Suppose a second Claude tool joins each request. The text editor tool can be used alongside other tools, on two conditions. The tool version must match the model being used, and the estimate must include the additional token usage of every tool in the request, so this lookup alone would no longer be enough.